**A pairing session on Claude token counts**

Two engineers sit down to work out how large their `CLAUDE.md` file is in tokens, the units a tokenizer cuts text into. Their service runs inference on `claude-opus-5-6`.

**Junior:** I only want one number right now. Do I need a script?

**Senior:** The `ant` CLI handles that. The `@./CLAUDE.md` in the message content references the file:

```sh
ant messages count-tokens --model claude-opus-5-6 \
  --message '{role: user, content: "@./CLAUDE.md"}' \
  --transform input_tokens -r
```

**Junior:** Could I put any Claude model after `--model`?

**Senior:** Use the one we run inference on. The Claude API's `count_tokens` endpoint gives model-specific counts.

**Junior:** Our service is TypeScript. What would the same check look like there?

**Senior:** With the Anthropic TypeScript SDK you write `await client.messages.countTokens({model, messages})` and take `.input_tokens` from the result.

**Junior:** Last thing. I edited the file this morning and want the change since the last commit.

**Senior:** The endpoint is stateless, so you count both texts and subtract. This uses the Anthropic Python SDK, with `git show` supplying the committed version:

```python
from anthropic import Anthropic
import subprocess

client = Anthropic()
def count(text: str) -> int:
    return client.messages.count_tokens(
        model="claude-opus-5-6",
        messages=[{"role": "user", "content": text}],
    ).input_tokens

before = subprocess.check_output(["git", "show", "HEAD:CLAUDE.md"], text=True)
after = open("CLAUDE.md").read()
print(count(after) - count(before))
```

**Junior:** So `before` comes from `HEAD`, `after` comes from disk, and the printed value is new minus old.

**Senior:** Correct, and both counts use the same model ID.